**I'm new to WebSockets and reading the RTMS bot example in the Zoom plugin. Am I right that the bot speaks first on the signaling socket, without waiting for Zoom to send anything?**

Yes. In the Zoom plugin's RTMS (Real-Time Media Streams) bot example, the handshake goes out as soon as the signaling WebSocket fires its `open` event. Inside the `ws.on('open', ...)` handler, the bot takes a timestamp, computes an HMAC-SHA256 signature, and sends a JSON message with three fields:

```javascript
ws.send(JSON.stringify({
    type: 'handshake',
    timestamp,
    signature
}));
```

The `type` field is the string `'handshake'`, `timestamp` comes from `Date.now()`, and `signature` is the hex digest. No incoming message is needed to trigger this send.